Reviewing a colleague's draft trust policy, cloud engineer Ingrid notices that it checks only the audience of incoming tokens. She wants to know which token value actually distinguishes their company from anyone else.

The identity tokens that Claude Tag presents to an AWS role carry three values:

- **Issuer:** `https://identity.anthropic.com/agents`, the URL of the identity provider created in AWS, including the `/agents` path.
- **Audience:** `sts.amazonaws.com`, which is the same for every organization and so can't identify hers.
- **Subject:** a string that starts with `wimse://identity.anthropic.com/org/<your organization ID>/agent/` and ends with one agent's ID. An agent is Claude's identity in one Slack channel.

The opening part of the subject is called the Subject prefix, and it contains the organization ID. The role's trust policy must require at least this prefix, so Ingrid sends the draft back for a condition on the subject.